**`overloaded_error` and the other 5xx type**

`overloaded_error` uses HTTP status 529 and signals that the service behind Claude Managed Agents (beta) is temporarily overloaded. The appropriate reaction is to retry with backoff, meaning a wait between attempts. It is one of two documented error types in the 5xx range for these endpoints. The other is `api_error`, which uses HTTP status 500 and reports that an internal server error occurred.